**People tell me to write a "concrete spec" when Claude Opus 4.8 designs a page. I'm a backend dev. What goes in one?**

Exact values go in, wherever you would otherwise write an adjective. Anthropic's sample brief for Claude Opus 4.8, a desktop landing page for a supplement brand, pins down these items:

- **Palette:** limited to `#E9ECEC, #C9D2D4, #8C9A9E, #44545B, #11171B`
- **Corners:** a 4px radius on cards, buttons, inputs and media frames
- **Font for sub texts:** Alumni Sans SC
- **Button hover:** `transition: all 160ms ease out`
- **Section order:** hero, benefit grid, formulation or ingredients, then the CTA (call to action)

Write your own brief the same way, with your hex codes, fonts and structure. The detail pays off because Claude Opus 4.8 follows explicit specs precisely.